**Do we have to write an MCP client?**

A marketing agency wants Claude to call the tools of a project tracker that the vendor exposes as a remote MCP server. A developer has estimated a week for building a client. A colleague, meanwhile, is building a desktop utility that talks to an MCP server on the user's laptop and reads its prompts and resources.

The first developer can skip the client. The MCP connector on Claude Platform connects Claude to remote MCP servers so that it can call their tools, with no MCP client of your own to run. The colleague's case is different: local servers, prompts and resources are typical reasons to run your own MCP client. For that path, the SDK's client-side MCP helpers convert between MCP types and Claude API types, so the conversion code doesn't have to be written by hand.